# How to write a `fallbacks` list

With server-side fallback (beta, header `server-side-fallback-2026-07-01`), the Claude API reruns a request on another model after a safety classifier refusal. To pick those models yourself, send `fallbacks` as a list. The model names below are placeholders.

```json
{
  "fallbacks": [
    { "model": "FIRST_PERMITTED_MODEL", "max_tokens": 2048 },
    { "model": "SECOND_PERMITTED_MODEL" }
  ]
}
```

1. **Choose one to three models.** A count outside that range returns a 400 error. Take every model from the requested model's permitted fallback models, and avoid repeats: once aliases resolve, no entry may match the requested model or another entry.
2. **Order them by preference.** The API works through the entries in sequence and gives each a single attempt.
3. **Use only the five allowed keys.** They are `model`, `max_tokens`, `thinking`, `output_config` and `speed`. An extra key produces a 400 error.
4. **Set options on each entry separately.** An attempt is built from the original request and its own entry. The second entry above doesn't pick up the 2048 from the first. Fields such as `messages`, `system`, `tools` and `tool_choice` pass through unchanged. A `max_tokens` value caps one attempt's output, so a stream can deliver more in total.
5. **Check the request against every model.** Validation covers all named models before anything runs. With settings resolved, the request has to be acceptable as a direct call to each of them.

Two situations end the list early. The API may accept a schema that it can't enforce on one of the fallback models, and then neither that model nor any later entry runs, and you get the refusal. Also, a refusal in a category excluded from server-side fallback, whether from the requested model or from a fallback model, is returned with no further attempts.